A failing end-of-session script doesn't change a session's outcome in Claude Code self-hosted environments (public beta, Team and Enterprise plans). The runner logs a failure of the `post-session` hook and otherwise ignores its exit status. It gives the hook up to 60 seconds by default each time a session ends, and that includes endings during runner shutdown. The flag that changes this limit is `--post-session-hook-timeout-sec`.